# A designer and an engineer settle the wording of an agent selector

Mara, a product designer, and Tom, an engineer, work for a partner integrating Claude Managed Agents (beta) into a project-management tool. They met to choose the text for a new selector.

**Mara:** Before I mock anything up, are we obliged to show the Claude name?

**Tom:** We aren't. Claude branding is optional for partners that integrate Managed Agents. Anthropic's branding rules only come into play once the product refers to Claude.

**Mara:** I do want to mention it. What wordings can I pick from?

**Tom:** Three are allowed. One is "Claude Agent". Another is plain "Claude", inside a menu that is already labeled "Agents". The third is "{YourAgentName} Powered by Claude", meant for partners that have an existing agent name.

**Mara:** The selector is a dropdown titled "Assign to", and it lists teammates as well.

**Tom:** Then write "Claude Agent". That's the preferred wording for dropdown menus. The short form depends on the "Agents" label, and "Assign to" doesn't supply it.

**Mara:** Suppose I build a separate menu and call it "Agents".

**Tom:** In that menu, the entry may read just "Claude".

**Mara:** Our marketing describes the agent as a coworker. Could the entry say "Claude Cowork"?

**Tom:** No, that name is on the prohibited list.

**Mara:** Even with "Agent" on the end, to match the approved pattern?

**Tom:** "Claude Cowork Agent" is listed as not allowed too. The extra word doesn't rescue it.

They shipped "Claude Agent" in the "Assign to" dropdown and "Claude" in the menu labeled "Agents".